Someone who keeps diagrams, documents and files in an Eraser workspace and wants to work on them from a Claude conversation has a Claude marketplace listing for that purpose. It covers generating and creating new items as well as reading and updating existing ones, all directly from Claude. The listing is named Eraser, carries an "Add to Claude" button, and is found at claude.com/marketplace/plugins/eraser.